# Questions and answers: data handling in the Claude for Microsoft 365 add-ins

These answers cover Claude for Excel, PowerPoint, Word and Outlook.

**What leaves my computer?**
The add-ins send your conversations to Anthropic. That includes the content Claude reads from your open workbooks, documents, presentations, email and calendar, along with any files you attach.

**How long does Anthropic keep it?**
Inputs and outputs are deleted from Anthropic's backend within 30 days of receipt or generation. The exceptions are described in Anthropic's privacy article "How long do you store my organization's data?".

**My organization set its own retention period. Does it apply?**
No. The add-ins do not inherit custom data retention settings.

**If I clear my chat history, is the conversation gone everywhere?**
It is gone only from your browser. Chat history is stored locally there, and you can clear it from Settings whenever you like. Doing so does not delete the messages or attached files that Anthropic keeps.

**Will add-in activity show up in Enterprise audit logs or data exports?**
It is included in neither.

**Is it covered by the Compliance API?**
Yes, for Enterprise organizations that have the Compliance API enabled. Audit logs and the Compliance API are separate features, so the absence from one says nothing about the other. Add-in sessions are included with no additional setup, under the same Compliance Access Keys.